**Troubleshooting: a Claude Managed Agents session is waiting and no alert came**

*Symptom.* A session in Claude Managed Agents (beta) has a tool call that nobody has answered, and your monitoring showed nothing.

*Cause 1: the webhook delivery was missed.* Webhooks are the main way to hear that a session needs attention, and each delivery's signature should be verified, but a delivery can fail to reach you. Add a scheduled job that lists your sessions and examines those that are idle. For each one, fetch the newest idle event by listing events with these values:

- `types`: `session.status_idle` (written `types[]` in curl, `--type` in the CLI, `Types` in C# and Go)
- `order`: `desc` (`--order` in the CLI, `Order` in C# and Go)
- `limit`: `1` (`--max-items` in the CLI, `Limit` in C# and Go)

A `stop_reason.type` of `requires_action` confirms that the next move is yours. The events holding the session up appear in `stop_reason.event_ids`.

*Cause 2: the session never went idle.* When workflow runs are open, or when the session uses async tools, a tool call can wait for your answer while the status remains `running`. A handler that reacts only to idle sessions overlooks such calls. Respond to each call as its event arrives. If the session has async tools, widen the scheduled job so that it also inspects `running` sessions for calls that await an answer.